So that the `gap-surfacer` skill can route gaps between a regulation and company policies, the policies need owners in the plugin's config. Where a matched policy has none, the summary table's Owner cell stays empty and the user is asked to assign one, either through `/regulatory-legal:cold-start-interview --redo` or by editing the policy library in the plugin's CLAUDE.md file. No remark about configuration appears if the library has policies in it and their owners are set. These rules come from `policy-diff`, a skill of the regulatory-legal plugin in Anthropic's claude-for-legal repository.